**Troubleshooting unattended Claude Code tasks**

These entries cover Remote Control, where the session runs on your machine and you steer it from a phone or browser, and cloud sessions, which run in a cloud VM.

**The Remote Control session shows as offline, but the computer is on.**
Power alone isn't enough: the `claude` process must also be running. Quitting the terminal or stopping the process takes the session offline. Sleep is different. After a laptop sleeps or closes, Claude Code reconnects automatically when the machine comes back online.

**A reopened cloud session has the conversation but not the test run.**
A cloud session stops after a period of inactivity, and its VM is reclaimed. Reopening brings back the conversation history. Background work that was still running when the session stopped is gone.

**Claude can't find recent changes in a cloud session started from the terminal.**
The VM cloned the GitHub remote of your current directory at your current branch; it did not copy your checkout. Uncommitted edits and unpushed commits stayed on your machine, so push before starting. Claude Code uploads the local repository only when there is no git remote or the Claude GitHub App isn't installed on the repo.

**An MCP server is missing in the cloud session.**
Servers added at local or user scope are saved in `~/.claude.json` on your machine, so they stay behind. Commit your own configuration to the repo.

**AWS SSO won't complete in the cloud session.**
An interactive sign-in of this kind needs a browser-based login, which can't run in a cloud session.

**A call to an outside service fails from the cloud VM.**
Network access is limited by default, so the VM may not be allowed to call that service.